**Preventing `Esc` from interrupting Claude in VS Code**

A stray press of `Esc` halts Claude mid-turn in the Claude Code VS Code extension, since that is the default. You can remove this role from the key and rely on the **Stop** button. Be aware that the key isn't fully disabled afterward, because pressing it continues to dismiss menus and to decline Claude's questions and permission requests. On extension v2.1.330 or later, turn off `claudeCode.escapeStopsClaude` to make the change.